**Q: Five skills in the CrowdStrike Falcon Fusion plugin. How does the right one get loaded?**

A skill router hook handles it. The CrowdStrike Falcon Fusion plugin, listed in the Claude marketplace, includes this hook, which detects workflow intent and loads the correct skill before Claude starts working. The skills cover orchestration, authoring, deployment, execution, and lookup file management for Falcon Fusion workflows. The listing's usage instruction is simply to describe the workflow you want to build, and the hook puts the matching skill in place ahead of Claude's work on it.